Anthropic's finance and strategy team took its first step with Claude Cowork by connecting it to the data warehouse via MCP (Model Context Protocol) and asking ad-hoc questions against live data. Anthropic describes three problems the team had before then. Dashboard builds took weeks. Alerts surfaced raw metrics with no context, such as "revenue down 3%" instead of "revenue down 3% driven by a dip in APAC enterprise renewals." The knowledge of which tables to query and how to interpret them lived in two or three people's heads.